`store.listen_database_url` (`CMA_STORE__LISTEN_DATABASE_URL`) gives a self-hosted Claude Managed Agents server the connection string for the single PostgreSQL connection on which it listens for notifications. `store.migrate_database_url` (`CMA_STORE__MIGRATE_DATABASE_URL`) gives the string that the server's `migrate` command uses. Each falls back to `store.database_url`, the main connection string, and each applies only with `store.backend: postgres`. A connection pooler in transaction mode can't carry either of these connections.